A `tool_result` block is the container that returns a custom tool's search results to the Claude Messages API. It belongs in a message with `"role": "user"`, its `tool_use_id` must equal the `id` of the assistant's `tool_use` block, and the `search_result` blocks go in its `content` array. Once one block there is a `search_result`, every block must be; any other type beside it causes a validation error.

```json
{
  "role": "user",
  "content": [
    {
      "type": "tool_result",
      "tool_use_id": "toolu_01A09q90qw90lq917835lq9",
      "content": [
        {
          "type": "search_result",
          "source": "https://docs.company.com/pricing",
          "title": "Pricing Plans",
          "content": [{ "type": "text", "text": "The Enterprise plan has custom pricing." }],
          "citations": { "enabled": true }
        }
      ]
    }
  ]
}
```